A vector database used for retrieval-augmented generation (RAG) should hold more than embeddings, the numbers generated from each chunk of text. The Claude Academy course "Building with the Claude API" stores the original chunk text, or at least a reference to it, alongside each embedding. The reason is that a later search has to return the actual text, and embedding numbers alone aren't useful as a result.